**A planning conversation before the cloud has been chosen**

Priya leads a team building a tutoring app with long sessions. She wants on-demand compaction, the beta feature in which the app sends a Messages API request with the `compaction` parameter and Claude returns a signed summary block that replaces earlier messages. Her colleague Tomas has compared four offerings.

**Priya:** We could end up on Google Cloud or Microsoft Foundry. Can we pick a model now without losing compaction later?

**Tomas:** Seven models support it on all four offerings, meaning both Google Cloud ones and both Foundry ones. They are Claude Opus 5.5, Claude Opus 5, Claude Opus 4.8, Claude Sonnet 5.6, Claude Sonnet 5.5, Claude Sonnet 5 and Claude Haiku 5.5.

**Priya:** Is there a second Haiku option?

**Tomas:** No. Claude Haiku 5.5 is the only Haiku model listed for the feature on any of the four.

**Priya:** Suppose Google wins. Does Anthropic managed versus Google managed matter?

**Tomas:** Not for this question. Claude Models on Google Cloud (Anthropic managed) and Claude Models on Google Cloud (Google managed) offer the beta through the Messages API on identical models, the same 17 as Microsoft Foundry (hosted on Anthropic).

**Priya:** And if we want Claude Fable 5.2 on Foundry?

**Tomas:** Then hosting decides it. Claude Fable 5.2, 5.1 and 5, along with Claude Mythos 5.2, 5.1 and 5, are listed for compaction only on the Foundry offering hosted on Anthropic. Microsoft Foundry (hosted on Azure) lists no Fable or Mythos model for it.

**Priya:** We'll prototype on Claude Sonnet 5.6 and revisit Fable once the hosting is settled.